Sofia, a data engineer, noticed Claude Code missing some of her instructions, so she divided her long instruction file into three smaller ones. The main file is now three lines long, yet Claude's behavior has not improved, and she cannot see why.

Her CLAUDE.md, the guidance file loaded at launch, uses imports, which are lines with an `@` and a file path:

```
@.claude/conventions/code-style.md
@.claude/conventions/testing.md
@.claude/conventions/workflow.md
```

When Claude launches, it expands each imported file inline, at the spot where it was referenced. Everything still loads up front, so Claude reads just as much context as before the split. Imports keep a long file tidy, but they do not shrink the load. To get more reliable rule-following, Sofia has to delete the lines she cannot justify, since Claude follows more of a leaner file.